**First time using Claude on Google Cloud, and I see "Anthropic managed" and "Google managed". Do they name Claude Opus 5.6 differently? I'm bringing over a Claude Opus 4.1 app.**

The name is shared. Claude Models on Google Cloud takes this ID for Claude Opus 5.6 in the Anthropic managed form and in the Google managed form:

```text
claude-opus-5-6
```

What needs attention is the endpoint on the Google managed side. Its regional endpoints don't serve Claude Opus 5.6. An app coming from Claude Opus 4.1 therefore has to use a global endpoint or a multi-region endpoint, and so does one coming from Claude Opus 4.5 or Claude Opus 4.6.